Re-running the task is never a method for viewing an earlier dynamic workflow in Claude Managed Agents (beta). A dynamic workflow is the plan an agent writes for a workflow run, and a new run has a new workflow. Whatever the second run produces describes the second run. For this reason the message that asks an agent to print its workflow ends with "Do not start another run." If the original cannot be printed, the earlier run's events and threads are the material to study.